"We have the health-data agreement signed, so which of our organizations qualify?" asks a developer at a speech-therapy software company that wants safeguards on its internal Claude code-review bot.

On Claude Platform, accepting the terms for Enterprise Frontier Safeguards (EFS, in beta) opens access only for organizations that don't process protected health information (PHI). Holding a Business Associate Agreement (BAA) with Anthropic leaves this rule as it is.

The company states which organizations are PHI-free in the Verification Portal at https://portal.anthropic.com. The developer shouldn't expect a standalone step every time: creating an organization there, or linking one, usually includes the confirmation. Anthropic keeps a record of it, so the developer verifies that the bot's organization handles no PHI in any workspace before creating or linking it.